**Self-test: sessions, vaults and data handling in Claude Managed Agents**

A vault holds one end user's third-party credentials, and a session receives it through `vault_ids`, as in this Python SDK call:

```python
session = client.beta.sessions.create(
    agent=agent.id,
    environment_id=environment.id,
    vault_ids=[vault.id],
    title="Alice's Slack digest",
)
```

Try each question before reading its answer.

**1. The session above is mid-task when someone archives the vault. Does the session halt?**
No. Sessions that are already running continue after the vault is archived.

**2. An hour later your code makes the same call with the same `vault.id`. What is the result?**
It fails. Any future session that references an archived vault fails.

**3. The session finishes. When does its transcript go away?**
Only when you delete it. Sessions are stateful resources, so a transcript has no automatic removal and persists until the developer acts.

**4. Which endpoints fall under the Managed Agents data handling status, and what is that status?**
The endpoints are `/v1/agents`, `/v1/sessions` and `/v1/environments`. None is HIPAA-eligible. None is eligible for zero data retention (ZDR), except when the deployment is self-hosted Managed Agents under Legacy ZDR.

**5. Would switching to a different Claude model get you a non-beta version of vaults?**
No. Vaults carry beta status on every model.

**6. Which beta header does the feature require, and what are such headers for?**
The header is `managed-agents-2026-04-01`. Beta headers give early access to experimental features and new model capabilities that are not yet part of the standard API.